**A build's scan is blocked, yet members still have the plugin**

Members are unaffected when a freshly uploaded build is held up by its content scan, as long as the plugin is pinned to a chosen served version. To see whether the result has changed, run the pipeline again without the upload and read the scan using the ID saved earlier. The blocked build does not prevent you from uploading further builds, and it needs no more checks after a later one is promoted. This is how a Plugins API release pipeline handles a new build after setup.